**I run a small shop and already have a website. I've read that Copy Any Design never takes a site's words or photos, so I assume rebuilding my own site on WeInc would wipe my content. Correct?**

That assumption is mistaken, with one condition attached. The rule about never taking words and photos applies to somebody else's site. When you ask Claude to "Rebuild my website on WeInc" through the Copy Any Design plugin, your own words and pictures are kept once WeInc confirms that the site is yours. The ownership confirmation is the condition: keeping your content depends on WeInc establishing that the website belongs to you. For any other site, WeInc says that only the design is copied.